**Settings to redo after moving to a new third-party configuration**

Expect to sign in to connectors again, reattach files to Code sessions, and repeat your **Always allow** choices once Claude Desktop on third-party (3P) has brought over old sessions. Your model, notification, and per-tool permission preferences need resetting too, since the automatic copy of earlier third-party sessions doesn't carry them. On 20.12914.0 or later, disabled tools and connectors remain disabled and tools set to ask retain that setting, unless your organization's configuration names the connector differently.